The admin page of a camping-gear rental chatbot prints raw error codes, and its developer wants to turn two unfamiliar ones into instructions that staff can follow. Both appear in `error.details.error_code` when the Safety Cases API answers a message read (a request to read a flagged message) with a 400 error.

`storage_bucket_unreadable` is specific: your bucket refused the read, so the bucket is what to fix.

`customer_storage_refusal_unattributed` is less precise. Either your customer-managed key or your bucket refused the read, and Anthropic can't tell which, so check both.

```python
HINTS = {
    "storage_bucket_unreadable": "Check the bucket.",
    "customer_storage_refusal_unattributed": "Check both the key and the bucket.",
}
```

In this Python table, each hint should be followed by the same advice: fix the cause, try the read again, and contact your Anthropic account team if the 400 continues.